Single-summary compaction and prune-then-drop are the two client-side ways to shrink Claude API history that stay valid on models running the preserved-thinking check, which compares the conversation as sent. In the first, the client replaces the history with one summary message and replays nothing earlier. In the second, the client prunes bulky tool results and then removes every later thinking block. That second route loses the reasoning those blocks contained.